**Sankey flow diagrams in Claude**

A Sankey flow diagram draws each path of a process as a flowing band, and the width of the band shows the volume on that path. Claude can transform process documentation into an interactive diagram of this kind. In the Claude Academy customer onboarding example, the Primary Path carries 62% and is the widest band, the Alternative Path carries 23%, the Enhanced Path carries 12%, and the Exit Path is a thin band at 3%.